To know what an application must do for a given Claude API tool, start with where that tool's code runs. If the application runs it and the developer wrote the schema, it is a user-defined tool. If the application runs it but Anthropic published the schema, it is an Anthropic-schema tool. When Anthropic runs the code, it is a server-executed tool. Each tool belongs to one of these three categories.